**Q: Can I introduce bash partway through a conversation without declaring it in `tools` up front? What happens if compaction hands it back to me?**

Yes, under the `inline-tools-2026-09-15` beta of the Claude Messages API. A `tool_addition` block offers a tool to the model from that point onward, and its `tool` can be a `tool_definition` object. The `definition` is a `BetaToolUnion`, the same object a `tools` entry holds, and the bash tools, code execution tools and `browser_toolset_20260801` all qualify.

```json
{
  "type": "tool_addition",
  "tool": {
    "type": "tool_definition",
    "definition": {"type": "bash_20250124", "name": "bash"}
  }
}
```

Such blocks can also appear in the `tool_changes` array of a compaction block, which summarizes previous context. Send those entries back unchanged with the block.